**Q: I keep hearing "context pollution" about Claude agents. What does it mean, and why does my bill rise faster the longer a ticket queue runs?**

Context pollution means that the results of a finished task remain in the conversation while the agent handles the next one. In the support agent from the Claude Cookbook's compaction tutorial (November 24, 2025), built on the Anthropic Python SDK tool runner, Ticket A's classification and drafted response were still in context while Ticket B was being processed.

The rising bill has the same cause. Without compaction, nothing leaves the history, so by the fifth ticket every API call also sends the data from all four previous tickets. Compaction, which replaces the history with a summary, removes that leftover detail.